**Before I connect it, I'd like the exact tool names. How many tools does the Flipsnack connector for Claude have, and what are they called?**

The Flipsnack connector, which works with the flipbook collections in your Flipsnack account, has 12 tools in its Claude marketplace listing:

- `collection_create`
- `collection_delete`
- `collection_get_collection`
- `collection_get_embed`
- `collection_get_list`
- `collection_get_permissions`
- `collection_get_reader_stats`
- `collection_get_stats`
- `collection_send_email`
- `collection_set_permissions`
- `collection_update`
- `user_get_stats`

Eleven of the names begin with `collection_`, and `user_get_stats` is the one that does not. Updating a collection, replacing its reader permissions and deleting it are marked as destructive, so the listing says Claude asks before running those actions.